The `Active matter:` line, found under `## Matter workspaces` in the practice-level CLAUDE.md, is the single source of truth for which matter is active in Anthropic's commercial-legal plugin (claude-for-legal repository). There is no separate state file. Running `/commercial-legal:matter-workspace switch <slug>` edits this line, and running `/commercial-legal:matter-workspace none` changes it to:

```
Active matter: none — practice-level context only
```